**Will a trial send disturb the monitoring?**

Tomás administers an Anthropic organization for an online retailer. His team watches the recorded delivery status of their trace destination, and he has avoided trial sends because he fears that a failed one would alter that status or switch the destination off. He also wonders whether a successful one would clear an old error.

Neither happens with the Claude API's Test a Telemetry Destination endpoint, `POST /v1/organizations/telemetry_destinations/{destination_id}/test`. The call sends one span named `anthropic.test` and reports the answer in its own response. The destination's configuration, its `state` and its `delivery_health` do not change.

Tomás therefore reads the outcome from the response's `result` field, either `success` or `failure`, and does not look for it in `delivery_health`. He should still leave 10 seconds between tests of one destination.